**`github_installation_permissions`, `plugin_ids`, `system_prompt_addendum`: the Bundle names**

`github_installation_permissions`, `plugin_ids`, and `system_prompt_addendum` are the three names used in the `updated_fields` list of `ccr_agent_proxy_profile_updated`, the Activity Feed event for a changed Claude Tag Bundle. In that order, they stand for the Bundle's repositories, its plugins, and its instructions. The words "proxy profile" in the event's name mean a Bundle. The Claude Tag API is in beta, and only Claude Enterprise organizations can use it.